A graduate student in finance is writing a thesis chapter that compares a Basel capital calculation for operational risk with one built from a distribution of losses. She would like to run both methods from Claude and needs to check that a single tool offers them.

The `pyvar-operational-risk` skill, included in the Pyvar Operational Risk plugin on the Claude marketplace, lists both. Its description names these functions among the 44 that it runs on the live pyvar.com API:

- Basel SMA capital
- the loss distribution approach (LDA/AMA) and OpVaR
- RCSA scoring
- KRI breach detection
- scenario analysis
- BEICF

The first two entries match her comparison: Basel SMA capital on one side, and the loss distribution approach on the other. To get the skill, she adds the plugin through "Add to Claude" at claude.com/marketplace/plugins/pyvar-operational-risk.